An unfamiliar web address in a vendor's message makes a developer at a wine distributor hesitate. Her sales team drafts quotes in the vendor's Claude-based assistant, and the vendor wants the company to fill in an application with Anthropic. She would like to know where the link leads and why the screens in the vendor's walkthrough never use the word "vendor".

The link opens the Verification Portal, which is Anthropic's site for applying to programs. A company that uses Claude inside a software vendor's product gets there through a link that the vendor supplies, and it can then apply for zero data retention or for Enterprise Frontier Safeguards (EFS, in beta). The portal has its own vocabulary: wherever it says "platform" or "partner", it means the vendor, in this case the maker of the quoting assistant.